`delivery_health.traces` is the part of the Claude API's Retrieve a Telemetry Destination response that reports the most recent delivery results for an OpenTelemetry destination. It contains three fields: `last_error`, `last_error_at`, and `last_success_at`. In the example response the first is a string and the other two are timestamps.

```json
"delivery_health": {
  "traces": {
    "last_error": "last_error",
    "last_error_at": "2019-12-27T18:11:19.117Z",
    "last_success_at": "2019-12-27T18:11:19.117Z"
  }
}
```